**Q: I've edited video for years, so two practical questions about the Video Creation Skills plugin for Claude: does anything check the result, and what file format do I end up with?**

According to its listing on the Claude plugin marketplace, Video Creation Skills reviews every video against automated quality gates, which are checks run automatically on the video. The listing says "every video", so the review applies across the types that the plugin makes: concept explainers, product demos, tutorials, launch clips and 9:16 reels. As for format, the plugin exports MP4s. What you end up with is an MP4 file of a branded, narrated video with word-synced captions.